# Review of a proposed log join for Claude for Word telemetry

**Context.** A company uses Claude for Word, one of the Claude for M365 add-ins, through an LLM gateway and sends traces to its own OpenTelemetry collector. Its spans do not name users, so an engineer proposed a way to attach a person to each session.

**Proposal under review**

1. Match the span attribute `session.id` against the identity provider's logs.
2. Where that fails, match `session.id` against the `session_id` key found inside `metadata.user_id` in the gateway's request logs.

**Comment on step 1: remove.** The identity provider never sees `session.id`. The add-in does not send it there, nor to the model provider, the gateway, or the bootstrap endpoint, so there is no row in those logs to join against.

**Comment on step 2: remove.** The names are similar, but these are separate identifiers. The `session_id` in `metadata.user_id` on a chat's model requests is an ID that the add-in maintains per saved chat. It does not equal the `session.id` on spans.

**Requested change.** Join through a model request instead. Choose any completed `agent.stream` span in the session, read its `request_id`, and look up the same value as a message `id` in the logs of whichever service the add-in calls. Here that is the gateway. For a direct connection it would be the cloud provider.

**Confirm before approval**

- Do the gateway logs record the message `id`?
- Do they identify each user? A single gateway token used by everyone does not do so by itself.

If either answer is no, the lookup cannot attribute the session to a user.